# How to bring existing objects under the Anthropic Terraform provider

Importing makes Terraform manage an object that already exists. With the Anthropic Terraform provider, the work has three stages: declare the import, complete the generated configuration, and apply.

**1. Declare the import.** An `import` block pairs a Terraform address (`to`) with the object's import ID (`id`). Each resource's reference page on the Terraform Registry shows its import ID.

```hcl
import {
  to = anthropic_workspace.research
  id = "wrkspc_01AbCdEf23GhIj"
}
```

Have Terraform write the resource block:

```bash
terraform plan -generate-config-out=generated.tf
```

**2. Fill the gaps in `generated.tf`.** Three kinds of value are missing from it:

| Missing value | Reason | Where it goes |
|---|---|---|
| Secrets | They can't be imported | Write-only arguments, whose names end in `_wo`, of vault credentials and of a deployment's GitHub repository |
| Skill files | They can't be imported | Each skill's `file` blocks |
| URLs | They are sensitive, so they are left `null` | Each agent's `mcp_servers`, and vault credentials' `mcp_server_url` and `token_endpoint` |

The `anthropic_beta_telemetry_destination` resource is a separate case. After import, it still has the request headers that it sends to your observability platform, for example that platform's API key. The generated block has no `headers_wo` argument, since the API never returns header values. If you want Terraform to manage those headers, set `headers_wo` together with a new `headers_wo_version` in one apply.

**3. Check and finish.** Run `terraform plan` to inspect the result. Then run `terraform apply`, which completes the import.